If a decision or pitfall should stick with a project in Claude Code Projects (public beta), tell Claude to remember it, in the project conversation or in a cloud thread; asking it to forget works the same way. Claude saves such notes as files that you can open under **Project settings > Memory**, where every file but `MEMORY.md` can be deleted. This store is called project memory, and it shouldn't be confused with the auto memory that local sessions use, which is a different thing.